Checking a library before an agent installs it is one of the developer tasks that Claude can help with when it has Mend.io's application security context. The others are validation of code that AI generated, investigation of findings detected by Mend.io, and remediation that uses what Mend already knows about the application's security. The Claude marketplace listing that adds these security steps to AI-assisted development is Mend AppSec MCP.